When a hook script in Claude Code should stop a tool call and tell Claude why, it prints the reason to stderr and then ends with a specific status:

```bash
echo "Blocked: Write operations not allowed. Use SELECT queries only." >&2
exit 2
```

Claude receives that stderr text as the error message. A script that finishes with `exit 0` does not block anything. This behavior belongs to `PreToolUse` hooks, and the blocking status is exit code 2.